Nine tools make up one Claude marketplace plugin for connecting customer intelligence to Claude. Three have names that refer to insights: `get_project_insight`, `get_insight_content` and `list_project_insights`. Another three refer to data: `get_data_content`, `get_project_data` and `list_project_data`. The remaining three are `get_project_highlights`, `search_workspace` and `get_dovetail_projects`. That last tool carries the name of the plugin that supplies all nine, which is Dovetail.